**Q: We stored a new version of our plugin with a rewritten description, but the Plugin object in the Plugins API still shows the old one. Is that a bug?**

Probably not. In the Plugins API for Claude Enterprise organizations, `description`, `display_name` and `manifest_version` on the Plugin object describe the served version, meaning the version claude.ai serves to members. They don't necessarily describe the newest one. Compare `served_version_id` with `latest_version_id`: if they differ, your new version isn't being served, and those three fields still reflect the one that is.

Each of the three can be null. Also, `manifest_version` is the served version's manifest `version` normalized for display, so don't assume it matches the manifest text character for character.

```json
"display_name": "Code Review Helper",
"manifest_version": "1.2.0"
```